**URL mode elicitation and its phishing risk**

URL mode elicitation is the Model Context Protocol (MCP) mechanism that lets a server direct a user to an external URL for sensitive interactions that must not pass through the MCP client. It returns a URL, and an attacker can send that URL to a victim. To counter this phishing risk, MCP version 2026-07-28 says the server MUST verify the identity of the user who opens the URL before it accepts any information.